**Generated stylesheets for design systems**

A user who adds a design system folder in Settings doesn't have to write its stylesheet by hand on Claude Desktop on third-party (3P) 6.6395.0 or later, because the app builds it from the values in `tokens.json`. A stylesheet already in the folder is replaced when its first comment states that it was generated from `tokens.json`. An admin who packages a design system as a plugin for the organization has to ship the stylesheet every time. The file in question is `tokens.css`.